**I'm auditing our IAM setup for skills on Claude Platform on AWS. What are the actions, and how much does the "get" one really expose?**

Skills have five actions in the `aws-external-anthropic` namespace. `CreateSkill` authorizes `POST /v1/skills`, `ListSkills` authorizes `GET /v1/skills`, and `DeleteSkill` authorizes `DELETE /v1/skills/{id}`. `UpdateSkill` handles creating and deleting individual versions. `GetSkill` covers four read routes:

```text
GET /v1/skills/{id}
GET /v1/skills/{id}/versions
GET /v1/skills/{id}/versions/{version}
GET /v1/skills/{id}/versions/{version}/content
```

The last route is the one to note in your audit. It downloads the content of a skill version, so `GetSkill` exposes skill bytes as well as metadata. A principal limited to read-only access can therefore retrieve what is inside a skill.